**Starting points that depend on nothing else**

A team that wants to begin without completing another play first has six options in Claude Academy's AI-native SDLC (software development lifecycle) playbook. Half belong to Build: "The CLAUDE.md," "Skills as institutional knowledge," and "Claude Code plan mode as the default starting point." Plan, Test and Deploy each contribute one, namely "Capture as intent.md," "Give Claude a feedback loop," and "Hooks as approval gates" respectively. Together they are the playbook's prerequisite-free plays.